**Draining a daily Claude Code limit too quickly**

If a daily limit in Claude Code disappears early, check which model handled the routine work. The quickest way to use up a limit is to spend the most expensive model on simple jobs like renames or boilerplate. That model is Opus, whose per-turn cost is several times Sonnet's, while Haiku is cheaper than both. The fix is a habit of matching the model to the job, switching with `/model`, which also lists the current versions for your account.